# Design note: which layer decides the model ID in a managed Claude Code deployment

Several parties can influence the model ID that Claude Code sends to a provider. This note records how they rank for our Amazon Bedrock rollout, which uses `modelOverrides` (the map from Anthropic model IDs to provider IDs) and `availableModels` (the allowlist).

**Built-in and discovered IDs rank below overrides.** An entry in `modelOverrides` replaces the built-in ID behind its `/model` picker row. On Bedrock it also takes precedence over inference profiles that Claude Code finds by itself at startup. Provider-native values, such as Bedrock inference profile ARNs or Microsoft Foundry deployment names, are forwarded without modification.

**Permission and routing stay separate.** The allowlist is checked against the Anthropic model ID. The override value plays no part in that check, so an `"opus"` entry still matches after Opus versions are mapped to ARNs. We can edit an ARN in the map without editing the allowlist entry.

**The enforced Default belongs to administrators.** When managed settings include `enforceAvailableModels`, the enforced Default resolves using only the `modelOverrides` found in managed settings. A version that an admin pins to an inference profile ARN is honored, while overrides in user or project settings have no influence on it.

**An embedding host can outrank managed model settings.** Some platforms embed Claude Code and set `CLAUDE_CODE_PROVIDER_MANAGED_BY_HOST`. On those platforms the host's model configuration takes precedence over managed model settings. The allowlist is the exception: a managed `availableModels` list remains in force unless the host supplies one of its own.